**Q: I was told a Zoom Video SDK web app can't run at all without SharedArrayBuffer. Is that still true, and what do I set on my server?**

It is not strictly required. The Video SDK for Web reference in the partner-built Zoom plugin (in the anthropics/knowledge-work-plugins repository) notes that as of SDK v1.11.2, SharedArrayBuffer is elective. The same reference still recommends configuring two headers on your server for optimal performance:

```
Cross-Origin-Opener-Policy: same-origin
Cross-Origin-Embedder-Policy: require-corp
```

So from v1.11.2 onward, treat these two headers as a performance recommendation for the Zoom Video SDK for Web. The first takes the value `same-origin` and the second takes `require-corp`.